**Click path for adding a tunneled MCP server as a connector in claude.ai?**

An Owner of the Claude Enterprise organization goes to **Organization settings > Connectors** and clicks **Add** or **Add connector**. They select the custom connector option, and pick **Web** if the dialog asks for a type. Next they enter the connector URL, check or enter the name, and choose the authentication settings. Finally they leave **Tunnel OAuth configuration** off and click **Add**. There are exceptions when the OAuth authorization server is inside your network or its source-IP allowlist blocks Anthropic. With no route for it on the tunnel, setting up OAuth sign-in replaces these steps. With a route but no split metadata, setting the **Tunnel OAuth configuration** replaces them.